**Q: Admin on an Enterprise plan here. Do I have to opt in before developers can use Claude Code's auto mode? And how would I block it?**

No opt-in is needed. On Team and Enterprise plans, auto mode is available by default. Auto mode is the Claude Code permission mode that runs without routine permission prompts while a classifier model reviews actions before they run.

To turn it off for the whole organization, set `permissions.disableAutoMode` to `"disable"` in managed settings. Doing so removes `auto` from the `Shift+Tab` cycle, and a session launched with `--permission-mode auto` starts in Manual mode instead. Manual mode asks before most actions that edit files, run shell commands, or reach the network.